The buying-committee workflow in the account-research skill of the Common Room plugin (Anthropic's knowledge-work-plugins repository) runs in five steps. Claude first lists the known contacts at the account with `commonroom_list_objects`, pulling title, persona from Spark (one of Common Room's research tools), scores and recent activity. It then maps those contacts to roles, names the gaps, and finds candidates for each gap. The fifth step saves the candidates that were chosen.